Interactive IBCS-style charts and tables of business data, explanations of variances, and data stories are three kinds of output that one plugin in the Claude marketplace is listed as producing (IBCS being the notation the visuals use). The package pairs an MCP connector with a set of skills that make use of it. Both the connector and the plugin carry the name Zebra BI.